### `user.custom_tool_result` has three keys

`user.custom_tool_result`, the Claude Managed Agents event that reports the output of a client-run tool, is a dictionary with three keys in the Python SDK. `type` is the literal string `"user.custom_tool_result"`. `custom_tool_use_id` holds the ID of the `agent.custom_tool_use` event being answered, such as `"sevt_abc123"`. `content` is a list of blocks, for example a single text block.

```python
{
    "type": "user.custom_tool_result",
    "custom_tool_use_id": "sevt_abc123",
    "content": [{"type": "text", "text": "All 42 tests passed."}],
}
```